Sending a late answer to a call can return 400 in Claude Managed Agents with async tools (beta) when the call was closed and the server has since archived its thread. One kind of thread closes calls in two ways of its own. Having its result accepted by the server ends its scripts and closes their calls. A stop that is not the budget does the same to scripts and open calls, even ones waiting on you, and also fails the thread. That kind is the thread of a workflow run, which otherwise behaves like a subagent's thread.